**Q: MCP Inspector CLI: how do I test at concurrency 10, 25, 50 and 100 back to back?**

Pass the levels to `--load-steps <list>` in a `--load` run. The Inspector runs one stage per level in the list:

```bash
mcp-inspector --cli <server> --method tools/call --tool-name search \
  --tool-arg query=mcp --load --load-steps 10,25,50,100 --load-step-duration 30
```

This command calls the `search` tool at concurrency 10, then 25, then 50, then 100, for 30 seconds each. A level means calls in flight unless you change it with `--load-step-by rate`. Leave out `--load-concurrency` here, because the steps already set concurrency and the flag is refused in that mode.